The Zoom OAuth 2.0 authorization URL is the address an app redirects a user to so that the user can grant it permission. The authentication reference of the Zoom plugin, in Anthropic's knowledge-work-plugins repository, gives it in this form:

```
https://zoom.us/oauth/authorize?response_type=code&client_id={clientId}&redirect_uri={redirectUri}
```

It carries three query parameters. `response_type` is set to `code`, while `client_id` and `redirect_uri` hold the placeholders `{clientId}` and `{redirectUri}`, which the app fills in.